When a person asks for a restored photo, or uses wording such as "repair damaged photo", "restore old photos" or "photo restoration", one component of the Claude marketplace's Photo Restoration plugin is meant to be used. According to its description, the result arrives as a finished file, delivered with Photo Restoration by MegaScenes. That component is named photo-restoration.